Refusal fallbacks are an opt-in feature of the Claude API: a request that is refused simply stops if the caller has not asked for them. For that reason, new code written for Claude Fable 5.2 (`claude-fable-5-2`) should include the server-side `fallbacks` parameter by default. The parameter is in beta and goes on the beta messages call. In the Claude Java SDK, these calls on the beta `MessageCreateParams.builder()` opt in:

```java
.fallbacksDefault()
.addBeta(AnthropicBeta.SERVER_SIDE_FALLBACK_2026_07_01)
```